# Review: a proposed Windows policy for Claude Desktop

A colleague proposes a lightweight policy for Windows developers. Each developer keeps a locally configured inference provider, and the policy sets no connection.

| Key | Scope | Stated purpose |
| - | - | - |
| `disableAutoUpdates` | machine (`HKLM`) | Control updates centrally |
| `allowedEgressHosts` | machine (`HKLM`) | Let shell commands in Code sessions reach internal hosts |
| `disableWslSessions` set to `false` | per user | Keep sessions in Windows Subsystem for Linux (WSL) working |
| `remoteFileDownloads` | left unset | "Keep today's behavior" |

**`allowedEgressHosts`: remove it.** In a policy without a connection, this key causes the policy to replace each developer's configuration. Claude Desktop would launch with nothing to connect to. To keep local configurations, drop the key and ask developers to list their hosts under **Capabilities > Allowed egress hosts** in the in-app configuration window. While that setting stays at **Not set** under such a policy, Claude Code's sandbox turns on where it can run and shell commands reach no host.

**`disableWslSessions`: wrong scope.** Claude Desktop disregards a per-user `false`. With a policy on the device, WSL sessions are refused until the machine policy in `HKLM` carries `disableWslSessions` set to `false`. Move the value there.

**`remoteFileDownloads`: the assumption is mistaken.** This key covers file downloads from an SSH host or WSL. Developers on Claude Desktop 6.6395.0 or later get `all` from an unset key only while the app finds no profile, policy, or other sign of an administrator. Once this policy lands, the unset key reads as `limited`. Set the key explicitly in the policy if a different value is wanted.

**`disableAutoUpdates`: acceptable.** It is an app-behavior key, so it does not displace the local configuration.